Hana, an analyst at a furniture maker, wants her Python script to send product catalogues to Anthropic's API, show what is already there, and clear out the editions that have been superseded.

The beta files resource in the Anthropic Python SDK, `client.beta.files`, has a method for each of the three steps:

```python
metadata = client.beta.files.upload(**params)
files = client.beta.files.list(**params)
deleted = client.beta.files.delete(file_id)
```

`upload` sends POST /v1/files and returns a `BetaFileMetadata`, the SDK's type for a file's metadata. `list` sends GET /v1/files and returns `SyncPageCursor[BetaFileMetadata]`. `delete` takes a file's ID, sends DELETE /v1/files/{file_id} and returns a `BetaDeletedFile`. The method for adding a file is named `upload` rather than `create`, unlike beta resources such as vaults and memory stores.